Dara maintains a small web shop's codebase and spends most of her day in a terminal. She already uses the Claude Security plugin for Claude Code, which scans a codebase for vulnerabilities, and she would like to start a scan by typing a command at her prompt.

The plugin includes a skill for this purpose, named `install-cli`. It writes the `claude-security` command to `~/.local/bin`, so that a user can run a scan by name from their shell. The skill's own description reads: "Write the claude-security command to ~/.local/bin, to run a scan by name from your shell."

The plugin is published in the GitHub repository anthropics/claude-plugins-official, and the skill is defined there in `plugins/claude-security/skills/install-cli/SKILL.md`. For Dara, the name to type is `claude-security`, and the directory that receives the command is `~/.local/bin`.